**Design note: two-stage test for suspect scaffold text in a Claude agent prompt**

*Goal.* During an eval-driven cost search on a Claude-powered agent, decide which scaffold instructions (the standing rules about how the agent works) matter before editing any of them.

*Stage 1: engagement census.* List the artifact each instruction demands, for example plan-file writes, forced reasoning blocks, capped or repeated reads, per-edit suite runs and narration phrases. Count those artifacts in transcripts that already exist. A transcript that includes the prompt also includes the prompt's own mentions of each marker, and those must be subtracted, or static text will be mistaken for engagement by the model. This Python helper assumes each transcript contains the prompt exactly once:

```python
def corrected_count(transcript: str, prompt: str, marker: str) -> int:
    return transcript.count(marker) - prompt.count(marker)
```

The plan should not assume a uniform outcome, because mixed results are the expected picture. In one measured census, a forced-reasoning ritual counted zero everywhere, while a plan-file instruction was engaged in 17 of 20 runs.

*Stage 2: two-cell ablation.* For a block that remains under suspicion, run two prompt variants on the eval:

- Cell A: the cleaned opener alone.
- Cell B: the cleaned opener plus the suspect block.

This comparison is cheap and settles whether the block is load-bearing, meaning that results depend on it. When the forced-reasoning ritual was tested this way, the cells came within 2% of each other on cost and tied exactly on the held quality gate. The supported conclusion was that the ritual was dead weight at the scale the test could detect.

*Caveat.* These numbers describe one measured case, and each app needs its own measurements.